During a planning call, someone told the developer of a community radio scheduling tool that Anthropic has "a notebook that writes your starting instructions for Claude." Nobody could remember where it lives, and the developer wants a first attempt at a prompt for on-air program blurbs.

The item in question is the prompt generator notebook, which holds the Claude Cookbook's metaprompt recipe for producing a first draft prompt. It sits in the GitHub repository `anthropics/claude-cookbooks`, on the `main` branch, at the path `misc/metaprompt.ipynb`. It opens in Google Colab through this address:

```
https://colab.research.google.com/github/anthropics/claude-cookbooks/blob/main/misc/metaprompt.ipynb
```

The notebook suits this developer because it is meant for people who have no draft yet. A draft is one of three prerequisites for prompt engineering with Claude; the other two are clear success criteria and ways to test empirically against them.